**Getting staff onto a version that is already installed**

A university's desktop team turns off Claude Desktop's own updates and pushes new versions itself. Lecturers leave the app open for weeks, so they keep running the old one.

Claude Desktop v3.6556.1 (2026-10-22) added two keys for third-party deployments. With `disableAutoUpdates` set and `installedUpdateEnforcementEnabled` set to `true`, Claude restarts into a version that was installed while it was open. `installedUpdateEnforcementHours` sets the wait, from 1 to 72 hours. Left unset, the wait is 72 hours and the restart then happens once the app is idle. On Windows (MSIX), Claude may stay closed until someone reopens it.

That release also added a "Relaunch to update" notice on macOS, Linux and Windows (MSIX installs). It appears on devices with `disableAutoUpdates` set when a newer version is installed while the app is open.